Wen sells computer accessories online and wants a text-message assistant that either answers shoppers or looks up their purchases. The Claude Cookbook's SMS assistant, built on the Claude API with the Python SDK, is a starting design. It gives Claude two tools: `send_text_to_user`, which sends a text message to a user, and `get_customer_info`, which looks up customer data by username. With both definitions in `tools` and the instructions in `system_prompt`, the request is:

```python
response = client.messages.create(
    system=system_prompt,
    model="claude-haiku-5-5",
    max_tokens=4096,
    tools=tools,
    tool_choice={"type": "any"},
    messages=[{"role": "user", "content": user_message}],
)
```

Because `any` requires some tool call, Claude Haiku 5.5 always either sends a text or fetches more customer information. The system prompt tells Claude not to call `get_customer_info` until the user has given a username. Claude Opus 5.5, Claude Sonnet 5.5 and Claude Fable 5.1 reject `any` with a 400.